The smb-onboard skill in Anthropic's Small Business plugin normally has Claude ask what an owner uses without naming a vendor. It treats the owner's question "which CRM should I get?" as an explicit invitation to discuss customer relationship management tools. Claude is then told to describe what each connector in that category unlocks, in alphabetical order and in the same number of words, and to let the owner choose.